The overnight billing job at a utility crashed, and the operations lead spent the weekend watching developers read code nobody had documented. He wonders whether this is bad luck or a pattern. The example maturity model in Anthropic's code modernization playbook, a four-level scale running from Ad hoc through Planned and Systematic to Optimized, describes his weekend as the Ad hoc level, the lowest one. At that level, legacy systems get attention only when something forces it: a failure, a programmer's retirement, or a regulatory deadline. Teams then scramble to decode undocumented code and to patch 30-year-old systems. He can check his own history against those three triggers. If every past change to the old system followed a failure, a retirement or a regulatory deadline, the Ad hoc description fits.